On a sticky note, a developer for a farm-equipment manuals chatbot has a project number, a bucket name and an `ekey_` key ID. He needs to get them to Anthropic in the right shape so that dealerships can use Claude through Enterprise Frontier Safeguards (EFS) on Google Cloud, which is in beta (Preview) and stores retained data in his bucket.

The data controls `update` method in the Python SDK saves them. Run it with admin access, since a Console Admin API key can't save buckets or keys:

```python
import anthropic

project_number = "123456789012"

client = anthropic.Anthropic()

controls = client.beta.organization.providers.google.projects.data_controls.update(
    project_number,
    cmek={
        "type": "enabled",
        "external_key_ids": {"us": "ekey_011CZkZFr7KpXc4nMgSvQh3w"},
    },
    storage={
        "type": "enabled",
        "buckets": {
            "us": {
                "project_number": "BUCKET_PROJECT_NUMBER",
                "bucket_name": "YOUR_BUCKET_US",
            },
        },
    },
)
```

The first argument identifies the project that calls Claude. Both `external_key_ids` and `buckets` are indexed by region, here `us`. A platform without its own key leaves out `cmek`, the customer-managed encryption key settings.